# Worked Example: A Camping Request to the Shopping Agent in Anthropic's Commerce Blueprint

Anthropic illustrates the shopping agent in its commerce blueprint for Claude with one customer request: "I need a tent, sleeping bag, and stove for a weekend trip with two kids." The walkthrough below maps that request onto the capabilities Anthropic lists for the agent.

**Where the request is made.** The customer is in the retailer's own app or website, because that is where the shopping agent lives. The blueprint's integration points link it to the catalog, cart, checkout, customer preferences and order history.

**Finding the items.** Three products are named, which makes this a multi-item request. The agent can search the catalog and put together the right set, and it can tailor its suggestions to preferences it remembers for this customer.

**Staying within the catalog.** Guardrails are designed to keep the prices and products the agent presents tied to actual catalog data. Anthropic also says the agent avoids manipulative upsell patterns.

**Showing the options.** Tents, comparisons between them and the cart can appear right in the conversation, rather than only as text.

**Buying.** The agent builds the cart and hands it to checkout. Payment is the retailer's responsibility, handled by its existing checkout or by an agentic payments provider.

**Service questions.** If the customer asks where an order is, how to return or exchange the sleeping bag, or what the refund policy says, the agent can answer in that same conversation instead of sending the customer to a support page.